A school secretary is assembling the autumn information pack for parents. Six separate files need to become one, two pages are out of date, a map was scanned sideways, and the result is too large to email comfortably. Afterwards the sports timetable has to go out as its own file.

The Avanquest PDF API Extension, an MCP server that gives Claude Desktop access to PDF tools via the Avanquest PDF API, lists tools for file and page work of this kind. Joining files is the job of `pdf_merge`, and dividing one is the job of `pdf_split`. Unwanted pages go with `pdf_delete_pages`, the sideways map calls for `pdf_rotate`, and `pdf_compress` handles compression. A further tool in the same group, `pdf_resize`, is listed for resizing.